# Commit history: building a TypeScript URL policy in four steps

These commits add a URL policy to a driver class named `MyBrowser`, built on the beta browser toolset in Anthropic's TypeScript SDK. The finished file comes first.

```typescript
import { type BetaURLContext, ToolError } from "@anthropic-ai/sdk/helpers/beta/toolsets";

const ALLOWED_HOSTS = ["example.com", "iana.org"];
const SCHEME_PREFIX = /^[a-z][a-z0-9+.-]*:/i;

function isAllowed(url: string): boolean {
  if (url.toLowerCase() === "about:blank") {
    return true;
  }
  const withScheme = SCHEME_PREFIX.test(url) ? url : `https://${url}`;
  const parsed = URL.parse(withScheme.replaceAll("\\", "/"));
  const host = parsed?.hostname ?? "";
  const listed = ALLOWED_HOSTS.some((name) => host === name || host.endsWith(`.${name}`));
  return (parsed?.protocol === "http:" || parsed?.protocol === "https:") && listed;
}

function urlPolicy(ctx: BetaURLContext, url: string): void {
  if (!isAllowed(url)) {
    throw new ToolError(`blocked: ${url} is not on an allowed host`);
  }
}

const browser = new MyBrowser(backend, { urlPolicy });
```

**Commit 1: add the hook.** One module exports both `ToolError` and the `BetaURLContext` type. Python splits them between `anthropic.tools` and `anthropic.tools.browser`. The policy goes in through the driver's constructor, alongside `backend`, our object that controls the browser. The SDK invokes it ahead of `navigate` with Claude's unmodified URL.

**Commit 2: move the rules into `isAllowed`.** The boolean function accepts `about:blank`. Otherwise it demands `http` or `https` and a listed host or one of its subdomains.

**Commit 3: normalize backslashes.** A browser treats `\` in a web URL as `/`, so the string is converted before `URL.parse` sees it.

**Commit 4: complete bare hosts in both places.** The SDK adds no scheme, so `example.com` reaches `navigate` bare. The driver now applies the same case-insensitive `SCHEME_PREFIX` test and prepends `https://`, which makes the opened page the one that was checked.

**Still open.** The result is example code and isn't production grade. A production version must parse URLs as the browser does.